**Q: Is there a checklist of typical ways config options go wrong together that Claude Security looks for?**

Yes. The Configuration Interaction Audit, stage 3 of the attack-surface-analysis skill in the Claude Security plugin for Claude Code, names eight interaction patterns for Claude to check:

1. Fallback downgrade
2. Master-switch shadowing
3. Normalization override
4. Precedence override
5. Mode crossover
6. Split enforcement
7. Limit bypass
8. Feature collision

Each describes a way that runtime options, or the sources that set them, can interact to weaken a security feature, override a setting or leave a feature unusable. Claude consults the list while looking for routes that reach a protected resource without passing the point where a check runs.